To follow what a PowerPoint slide worker did in a Claude for M365 trace, open the `agent.tool_execution` span of its `delegate_slides` call. The worker's tool calls are children of that span. Its model requests are usually found there too, since a request made by a tool is normally nested under that tool's execution span. The span type for such a request is `agent.subagent_stream`.